Strangers send pull requests to Parisa Morales's public repository every week, and she asks whether an AI reviewer can safely run on all of them. For Anthropic's claude-code-security-review GitHub Action, the README's answer is no. The action is not hardened against prompt injection, an attack in which text placed in the reviewed material tries to steer the model, and it should be used only on pull requests that are trusted.

The README recommends a specific GitHub setting to enforce this: in the repository's Actions settings, choose "Require approval for all external contributors". With that option on, workflows triggered by outside contributors wait until a maintainer has reviewed the pull request. Parisa enables it, so the security review starts on an outsider's change only after she or another maintainer has looked at it.